# Proposal assessment: a target of zero untagged chat spend

**Proposal.** Make a chat and session tag required, then expect the rows with a `null` `tags.claude_apps` value to disappear from Usage and Cost Analytics API reports (beta header `analytics-usage-cost-2026-08-24`). Those rows appear when a request groups by `tags.claude_apps[<key>]`.

**Finding.** A required tag doesn't remove those rows. The API treats rows with no value as expected whether or not the tag is required.

| Usage or cost reported as `null` | Detail |
| --- | --- |
| Chats and sessions without a value | All incognito chats belong to this group. |
| claude.ai Research | Each run puts part of its cost here, and a tag on the chat makes no difference. |
| Projects without a value for the tag | This holds even for a chat or session that had a value before it moved into the project. |
| Apps without tagging | Members can't set tags in some apps. |
| Missing project record | The usage occurred in a project, but no project is recorded for it. |
| Tag not sent | The chat or session is tagged, yet the app left the tag off some of its usage. |

**Illustration.** A member tags a chat, starts a Research run in it, and later moves the chat into a project that has no value for the tag. Part of the run's cost and the usage inside that project both end up under `null`.

**Recommendation.** Drop the zero target. Show the `null` rows as their own line in the report, and include them when adding rows to compare with the total.